Subscribers to a coffee delivery service ask about late boxes and skipped months. The company sells in five countries, and its developer has estimated five chatbot projects, one per language. One project is enough, because a single customer support chatbot built on Claude can serve customers in many languages. Multilingual support is always on in the Messages API, for every model. When subscribers pick a language in the app, the chatbot should interpolate that choice into the system prompt rather than rely on inference from the message. In Python with Claude Opus 5.6:

```python
import anthropic

client = anthropic.Anthropic()
language = "Italian"

message = client.messages.create(
    model="claude-opus-5-6",
    max_tokens=1024,
    system=f"Always respond in {language}, regardless of the language the user writes in.",
    messages=[{"role": "user", "content": "Can I skip next month's box?"}],
)

print(message.content)
```

Performance varies by language, so each of the five should be tested.